The Claude Enterprise Analytics API, the Analytics dashboard in claude.ai, and OpenTelemetry export are the three options for tracking Claude Code usage under Claude subscription plans, which the Claude Code Analytics API omits. Their availability differs. The Claude Enterprise Analytics API serves Claude Enterprise organizations and isn't offered on other plans. The claude.ai dashboard is available on Team and Enterprise plans. OpenTelemetry export works whatever the plan.